**No prompt to answer, so no changes made**

At a terminal, syncing Claude Managed Agents files shows a plan and then asks (y)es, (n)o or (d)etails. A shell without a terminal, such as a coding agent's, gets no such question: the Anthropic CLI's `ant apply` (2.18.0 or later) outputs the plan and quits with every resource untouched. To proceed, show the user the output of `ant apply --dry-run` and wait for them to say go ahead. Their consent, and not the agent's own judgment, is what the `--yes` flag expresses.